# Vertex credentials in Claude Desktop on 3P

The managed configuration of Claude Desktop on 3P (third-party) includes a Vertex key named `inferenceVertexCredentialsFile`, shown in the app as "GCP credentials file path." It is a string, available since version 1.2581.0, and its value is the full path to a service-account JSON file. An administrator who leaves it unset gets a different behavior: Claude Desktop uses Application Default Credentials.

## Code sessions over SSH

The key also decides which credentials a Code session uses when it runs over SSH on a Linux or macOS host.

With the key set, the session looks for the file at the same place under the user's home folder on the remote host. If the local path is `/Users/dana/gcp/sa.json` and Dana's home folder is `/Users/dana`, the session uses `gcp/sa.json` under her home folder on the host. A file kept outside the home folder on the local computer is the exception, and such sessions need a launcher.

With the key unset, the session uses the file that this command leaves on the remote host:

```
gcloud auth application-default login
```

## Approval of the value

`inferenceVertexCredentialsFile` is labeled "Consent required." When a bootstrap server, a server that returns configuration values to the app, delivers the path, it applies only after the user approves it. The exception is a server whose address was set by machine-scoped device management, and the `trustBootstrapDelivery` key overrides that default. A path set in an MDM profile, the local configuration file or the Enterprise Admin Console needs no approval.